An oral-history archive has an agent index several hundred interview transcripts overnight. Its developer exposed an HTTP endpoint, expecting a callback when the batch ended, and nothing ever arrived.

The batch is a dynamic workflow run in Claude Managed Agents (beta header `managed-agents-2026-04-01`), meaning a job the agent plans itself and spreads across many agent threads. Its `workflow_run.*` events have no webhooks, so the endpoint will never receive them. The archive's backend has two ways to get them: read the stream of the session's primary thread, or list the session's events, which returns them too.

The event to wait for is `workflow_run.status_ended`, always a run's last status event. Its `result.type` is `completed`, `error` or `stopped`. A failing run sends `workflow_run.error` first, so the backend should keep tracking the run until `status_ended` arrives.